Client details for a Claude Compliance API activity sit inside its `actor` object when the performer is a signed-in user, a person not yet signed in, or an API key. The fields are `ip_address` and `user_agent`, found beside `user_id` and `email_address` on `user_actor`, `unauthenticated_email_address` on `unauthenticated_user_actor`, `api_key_id` on `api_actor` and `admin_api_key_id` on `admin_api_key_actor`. If the address reads `0.0.0.0` on `platform_memory_deleted`, `platform_memory_updated`, `platform_memory_created` or `platform_memory_store_created`, none was captured, and the value leaves open whether Anthropic or the user acted.